A researcher collecting figures from a web table would like her browser agent to run a short script inside the open page and get the answer back. The browser-use-demo in Anthropic's anthropics/claude-quickstarts repository supports this through the `execute_js` action, which was added to its browser tool in `browser_use_demo/tools/browser.py` on 12/19/25.

`execute_js` executes JavaScript code in the page context, meaning within the loaded web page itself. It does so using the `page.evaluate()` API of Playwright, the tool the demo relies on for browser automation with Claude. The action returns the result of the last expression in the code. For the researcher, that detail decides how to write the script: whatever value she wants returned should come from its final expression. The `hover` action arrived in the same 12/19/25 change.